Failing API requests and lost access to the Enterprise Frontier Safeguards beta are both possible when a Claude Platform organization has its confirmation about protected health information (PHI) taken away. An organization can't make that change itself, since Anthropic support alone is able to do it. The item being removed is the no-PHI record, Anthropic's record that the organization processes no PHI.